Ingrid is building event delivery for her remote MCP server and puts signing keys in the server's published JSON description. She needs to know how to host that file so the MCP Inspector will use them.

The file is a Server Card, and its remotes (connectable endpoints) can carry `extensionsInfo` entries. Since version 2.21.0, the Inspector web client lists each entry with a badge under **Extensions info**, in the **Server Card** section of **Connection Info** for a Streamable HTTP or SSE connection.

An entry earns **Trusted** only when three conditions hold: the card arrived over HTTPS, it came from the remote URL's own origin, and there was no cross-origin redirect. The Inspector uses trusted entries exclusively, which is how the Events webhook receiver treats signing keys.